**Hoping to get a webhook when a session finishes and to attach a GitHub repo as a resource. Possible with Claude Managed Agents on Amazon Bedrock?**

Neither is offered. In the Amazon Bedrock beta of Claude Managed Agents, webhook notifications and GitHub repository resources are among these unavailable features:

* Credential vaults
* Dreams
* Dynamic workflows
* Fast mode
* GitHub repository resources
* Session outcomes
* Webhook notifications

The general Claude Managed Agents guides describe the Claude API, so a feature appearing in them doesn't mean Amazon Bedrock has it. AWS's "Claude Managed Agents preview availability and limitations" page says more about where Amazon Bedrock differs from the Anthropic-hosted service and what to use instead.